**Q: The system prompt preview in my Claude Code traces stops at 500 characters. Can I export the whole prompt?**

Yes, through an event rather than the `system_prompt_preview` span attribute. With detailed beta tracing active (`ENABLE_BETA_TRACING_DETAILED=1` plus `BETA_TRACING_ENDPOINT`) and `OTEL_LOG_USER_PROMPTS=1`, Claude Code emits a `claude_code.system_prompt` event that carries the complete system prompt. The text is truncated at the content limit, which is 60 KB by default.

Don't expect one event per request. The event arrives the first time a session sends each distinct system prompt, and it arrives again after compaction. Detailed beta tracing has a high export volume and is for debugging only; interactive CLI sessions also require your organization to be allowlisted.